A developer at a government agency had heard that colleagues in private companies were using Claude's coding and desktop tools, and she wanted to know whether her own team could get them. The answer came in an Anthropic changelog entry dated July 7, 2026: Claude Code and Claude Cowork were both available to public sector teams in Claude for Government Desktop. The entry lists Desktop as the surface, so the place for her team to use the two tools is the Claude for Government Desktop application. One condition belongs in any note she sends to her manager. Anthropic labeled the release a beta and described both Claude Code and Claude Cowork as being in public beta in Claude for Government Desktop as of that date.